"Building effective human-agent teams," Anthropic's article of June 24, 2026, notes two ways people manage what reaches the humans on a team. Some have agents whose sole role is deciding how to batch and elevate only the most important communication for human team members. Others set guardrails around how much work agents should do per day, so that humans can meaningfully engage with it. Such guardrails, the article says, ensure that humans maintain skills that are important to them and that the number of items requiring human review stays sustainable.